**The `deferred` field of `srt-win profile forget --json`**

`deferred` is where `srt-win profile forget --json` reports certain paths while removing the user-profile read grant of Anthropic Sandbox Runtime (srt) on Windows (alpha). It holds recorded paths that lie on a volume that cannot be reached and have nothing recorded that could find them when the volume returns. Such a path does not hold the removal open. It is no longer recorded afterwards, and it may still carry the sandbox group's entry if the volume returns.